A logistics company sells a shipment-tracking assistant that different customers host on different clouds. The team wants quick answers with no reasoning step beforehand, and wonders whether that option is experimental on some of those clouds.

Turning off thinking for Claude is a stable feature on each of these platforms: the Claude API, Amazon Bedrock (bedrock-runtime included), Claude Platform on AWS, Claude Models on Google Cloud in both Anthropic managed and Google managed forms, and Microsoft Foundry. The feature is also eligible for zero data retention (ZDR), although restrictions apply to Covered Models.

The model rule is identical on all of them. Claude Sonnet 5.5 takes the thinking type `between_tools`, Claude Haiku 5.5 and Claude Opus 5 take `disabled`, and each of the three needs `high` effort or lower.